A developmental biologist merged samples from several runs, and the merge worked too well: cell populations she knows are distinct now overlap.

In the scvi-tools troubleshooting guide from Anthropic's Bio-Research plugin (repository anthropics/knowledge-work-plugins), this is over-correction: the model removes too much variation and biological signal is lost. The guide gives three remedies. One is scANVI, a model built from an existing scVI model with cell type labels, here taken from the `cell_type` column. Another is reducing model capacity to 10 latent dimensions. The third is registering the batch column as a categorical covariate instead of as `batch_key`, which the guide calls less aggressive.

```python
scvi.model.SCANVI.from_scvi_model(scvi_model, labels_key="cell_type")

model = scvi.model.SCVI(adata, n_latent=10)

scvi.model.SCVI.setup_anndata(
    adata,
    layer="counts",
    categorical_covariate_keys=["batch"]  # Less aggressive than batch_key
)
```